**Q: I'm forking sessions in a TypeScript Agent SDK app and need the copied messages to keep their original IDs. I also want the subagent history to come along. What should I call?**

Two alpha functions cover this, and both require Agent SDK v0.3.354 or later.

Use `copyTranscriptForFork()` in place of `forkSession()` when you want to keep each message's UUID. It copies a session's transcript for a fork into a writable stream that your application passes in. A fork, in this sense, is a new session built from a copy of an existing transcript, so the conversation can go in another direction while the original stays unchanged.

For the subagent history, call `copySubagentsForFork()`, which copies subagent transcripts from a session to its fork.